**The `results_url` field of a Message Batch**

`results_url` is a field in the response of the Claude API's Retrieve a Message Batch endpoint (`GET /v1/messages/batches/{message_batch_id}`). It holds the URL to which a client makes a request in order to access the results of the batch. In the example response, the value has the form `https://api.anthropic.com/v1/messages/batches/{message_batch_id}/results`:

```json
"results_url": "https://api.anthropic.com/v1/messages/batches/msgbatch_013Zva2CMHLNnXjNJJKqJ2EF/results"
```